A developer at a small ferry company is building a passenger chat assistant on Claude through Amazon Bedrock. Passengers want to know whether the 4 p.m. crossing is delayed, and that answer lives in the company's scheduling system, which Claude has never seen.

The feature that fits is tool use. Tools allow Claude to access information from the outside world by creating a bridge between Claude and external data sources, such as this scheduling system. The developer sends Claude the passenger's question along with instructions on how to get extra data. Claude asks for the specific data it needs, the developer's server runs code to fetch it from the schedule, and Claude uses the returned data to give the passenger a complete, informed answer.